**How managed settings reach Claude Desktop sessions**

Organizations on Team or Enterprise plans can control Claude Code in the Claude Desktop app (its **Code** tab) with managed settings, which override project and user settings. An administrator can deploy a managed settings file to a machine or push settings remotely through the admin console. The remotely delivered kind is called server-managed settings. Which of these a session receives depends on where the session runs.

A **local session** runs on the user's own machine, and a managed settings file deployed to that disk applies to it. Settings from the admin console also reach a local session on Anthropic's API, provided that the session authenticates with an eligible login. In that case Claude Code by default ignores most of the file on disk.

A **cloud session** runs on an Anthropic-managed VM. It receives server-managed settings, while files deployed to the user's device never reach it. When a cloud session is routed to a self-hosted environment, it also reads the managed settings file in the runner image, and Claude Code's rules for combining managed sources decide when that file applies. Self-hosted sessions on Amazon Bedrock or Google Cloud's Agent Platform are an exception: they don't receive server-managed settings.

An **SSH session** runs Claude Code on a remote machine with Desktop as the interface. The session reads the managed settings file on the remote host unless a higher-ranked source takes priority. Four keys are read on the local machine by Desktop itself: `sshConfigs`, `sshHostAllowlist`, `disableSshSavedPasswords`, and `disableDesktopLocalSessions`.

Model restrictions need no Desktop-specific treatment. A restriction such as `availableModels` is enforced in Desktop's Claude Code sessions the same way as in the terminal CLI.